Some workflows need a helper script as well as written instructions. A skill kept in a GitHub repository for the Claude Managed Agents beta can carry both, because its directory under the root `.claude/skills/` may include scripts and other resources. A release skill, for example, can have `release-process/scripts/run_checks.sh` next to its instruction file. That file follows the format already used for custom skills uploaded to a workspace, and it has the same name, `SKILL.md`.

```
.claude/skills/
  release-process/
    SKILL.md
    scripts/
      run_checks.sh
```